A university IT team keeps a database of the Claude plugins in its organization and refreshes only the rows that appear to have changed. Weeks later, the database still lists plugins that no longer exist.

With the Plugins API (Claude Enterprise only), a nightly security inventory should read everything on every run. Request the list and continue through the pages until `next_page` is `null`:

```
GET /v1/organizations/plugins?limit=100
```

For each plugin, read `reach`, which summarizes how far the served version reaches on members' machines and beyond, and `content_scan`, that version's scan result. Both come with the list.

The full pass also fixes the stale rows. When a Git synchronization or an account deletion removes a plugin, no event announces it. Its absence from the complete list is what shows that it is gone.